**Blocking household devices in a smart-home advisor**

Out of habit, the developer of a smart-home advice agent adds `localhost`, `printer.local` and `hub.internal` to the sites its page reader must avoid. The agent will not save.

Claude Managed Agents rejects local and internal hostnames in `blocked_domains` and `allowed_domains` alike. The refused names are `localhost` and any host ending in `.localhost`, `.local`, `.internal`, `.localdomain` or `.invalid`. A request containing one returns a 400 `invalid_request_error` whose message names the list and the zero-based position of the entry.

The fix is to delete those entries. `web_search` and `web_fetch` run on Anthropic's servers, not in the agent's sandbox, and their lists take registrable domain names or subdomains of them, such as `ads.example.com`. If the deletions leave nothing in the list, omit the field or send `null`, because an empty list is rejected too.